**A mentoring conversation: feeding a leadership report from the Claude Code Analytics API**

**Junior engineer:** The director wants numbers to support giving Claude Code to two more teams. Where do I get them?

**Senior engineer:** From the Claude Code Analytics API. It lets you export data for executive dashboards and management reports, and justifying or expanding adoption internally is a use it is meant for. We have a Claude Console organization and an Admin API key, so start with this:

```bash
curl "https://api.anthropic.com/v1/organizations/usage_report/claude_code?\
starting_at=2025-09-08&\
limit=20" \
  -H "anthropic-version: 2026-10-21" \
  -H "x-api-key: $ANTHROPIC_ADMIN_KEY"
```

**Junior:** I got 20 records, and we have far more developers than that.

**Senior:** You asked for 20 per page. The API paginates with cursors, which keeps paging stable on large datasets. Take the cursor from the response's `next_page` field and send it as `page`, keeping `starting_at` the same:

```bash
curl "https://api.anthropic.com/v1/organizations/usage_report/claude_code?\
starting_at=2025-09-08&\
page=page_MjAyNS0wNS0xNFQwMDowMDowMFo=" \
  -H "anthropic-version: 2026-10-21" \
  -H "x-api-key: $ANTHROPIC_ADMIN_KEY"
```

**Junior:** Can I calculate the next cursor myself and skip ahead?

**Senior:** No. The cursor is opaque, so use the value that the API handed you.

**Junior:** The director will want this refreshed regularly, so I'll turn it into a small service.

**Senior:** Then it's an integration, and it should set a User-Agent header. That helps Anthropic understand usage patterns. Follow this shape with our own app name, version and URL:

```text
User-Agent: YourApp/1.0.0 (https://example.com)
```